**Q: Does sec-default only protect env vars we list in managed settings?**

No. Claude Code's sec-default mod pins more than the variables in managed `env`. Where policy names a launcher, a person's plugin (one the user installed) is refused any write or unset of the launcher's variable. There are also nine variables that move where policy and sign-in are read from, and sec-default refuses a person's plugin a write of these on every build, whatever managed settings hold. The reason is that writing one of the nine would point a later load or launch at another policy.